While reading proxy logs for a travel-booking agent, a developer sees some model calls arrive twice: the proxy answers the first with a `400`, and a slightly different copy follows. The agent runs on a self-hosted Claude Managed Agents server with the `anthropic` provider, and `ANTHROPIC_BASE_URL` names the proxy.

The pattern comes from `inference.model_fallback`, which applies to `anthropic` only and defaults to `true`. It makes model calls ask for server-side fallback. Such calls carry a `fallbacks` field and the header `anthropic-beta: server-side-fallback-2026-07-01`. A proxy might reject either one. When it answers with a `400` or a `422`, the server sends the call again without them.

He can change the proxy to accept the field and header, or stop the server from asking for fallback:

```yaml
inference:
  model_fallback: false
```

The matching environment variable is `CMA_INFERENCE__MODEL_FALLBACK`.